**Assembling the second request of a Skills conversation**

*The Excel Skill built and analyzed sales data. What exactly goes into request two, in Python, when I ask about revenue?*

Send three messages: the original user prompt, an assistant message made from the first response's text blocks joined with `"\n"`, and your new question. The reused container ID carries the execution state, and it travels with the Agent Skills list and the code execution tool. With `response1` as the first Messages API response:

```python
messages = [
    {"role": "user", "content": "Create a sample sales dataset and analyze it"},
    {
        "role": "assistant",
        "content": "\n".join(
            block.text for block in response1.content if block.type == "text"
        ),
    },
    {"role": "user", "content": "What was the total revenue?"},
]

response2 = client.messages.create(
    model="claude-opus-5-6",
    max_tokens=4096,
    container={
        "id": response1.container.id,
        "skills": [{"type": "anthropic", "skill_id": "xlsx", "version": "latest"}],
    },
    messages=messages,
    tools=[{"type": "code_execution_20250825", "name": "code_execution"}],
)
```